Amazon Bedrock sets two size constraints on images sent to Claude through the Messages API. Each image may be at most 5 MB, and the measurement is taken on the base64-encoded form. Bedrock also has a lower total request size, so a request holding several images has to respect both the per-image cap and the limit on the whole request.